Turning off Claude Code plugins in bulk, both installed ones and synced ones, takes a single shell command: `claude plugin disable -a`, also written `--all`. Plugins that the organization requires are left enabled, and so are their dependencies. Neither a plugin name nor `--scope` may accompany the flag. A bare `claude plugin disable`, with no name and no `--all`, ends with exit code `1` and the message `Please specify a plugin name or use --all to disable all plugins`.